Step 0 of the Common Room `watchlist` skill is titled "Define the Watchlist". It fetches the `Me` object and sets the watchlist as accounts, champions, or both. Accounts default to "My Segments" or the accounts the seller owns, unless the seller names a segment or a list of domains. They are sorted by the lead score the seller uses for accounts. The available scores are listed with objectType LeadScore, and the skill tells Claude to ask once if the right score isn't obvious and then reuse it.